What a company has actually decided about AI cannot be replaced by generic AI ethics reasoning. That position explains why one skill in Anthropic's claude-for-legal repository has Claude begin with the practice profile, whose use case registry and red lines it regards as authoritative. The file is:

```
~/.claude/plugins/config/claude-for-legal/ai-governance-legal/CLAUDE.md
```

An unpopulated registry means Claude should halt and point the user to setup. These instructions come from use-case-triage, in the ai-governance-legal plugin.